Permission from one account team isn't enough. A company that serves Claude to its own customers through Amazon Bedrock needs the go-ahead from both its AWS account team and its Anthropic account team before it applies to offer Enterprise Frontier Safeguards (EFS) as a platform. On the Anthropic side it also needs an organization and a command-line tool signed in with the Organization Admin role. That tool is the `ant` CLI.